The head of enablement at a logistics firm has two questions about one day of Claude use: which artifact formats were created and shared across the company, and how that looks for each product when only Markdown is counted.

Get Artifact Activity, the beta Claude API endpoint `GET /v1/organizations/analytics/artifacts`, serves both. By default it returns the organization's full (`artifact_type`, `is_shared`) cube, meaning activity broken out by format and sharing state together. Adding `group_by[]` breaks that cube out per product, per member or per RBAC (role-based access control) group. Adding `filter[]` scopes it to a subset. Her second question uses both, with a key that has the `read:analytics` scope:

```bash
curl -G https://api.anthropic.com/v1/organizations/analytics/artifacts \
    -H "Authorization: Bearer $ANTHROPIC_API_KEY" \
    -d 'date=2026-09-01' \
    -d 'group_by[]=product' \
    -d 'filter[]=artifact_type:text/markdown'
```